**Before and after: a Claude insurance chatbot gains a quote tool**

**Before.** A customer writes, "What would I pay each month?" The chatbot has only static prompt text about coverage types and no way to reach a pricing system.

**The change.** Client-side tool use on the Claude API lets Claude act and fetch information dynamically. The developer first lists the external tools or APIs the prompt should use. In Anthropic's Python SDK example the list has one item, `get_quote`, whose `input_schema` declares five described properties: the strings `make` and `model`, and the integers `year`, `mileage` and `driver_age`. All five are named in `required`.

**After.** Claude can now respond with a `tool_use` block, which carries the tool's `name`, an `input` holding the arguments, and an `id`. That block is a signal. The definition computes no premium, so the application runs its own Python `get_quote` function with the arguments Claude chose and then reports back:

```python
messages.append({"role": "assistant", "content": response.content})
messages.append(
    {
        "role": "user",
        "content": [
            {
                "type": "tool_result",
                "tool_use_id": tool_use.id,
                "content": f"{result}",
            }
        ],
    }
)
```

In this code, `response` is the reply from `messages.create`, `tool_use` is the block inside it, and `result` is the tool's output. Three details matter:

- The assistant message holding `response.content` goes in ahead of the result.
- The result travels in a message with role `user`, whose `content` is a list.
- `tool_use_id` matches the `id` of the request, and the result is converted to a string.

A follow-up `messages.create` call with this history produces the reply that the customer reads.